`render_citation_page` is the CAIS tool that Anthropic's Claude for Financial Advisors plugin has Claude call to show an advisor a page that CAISey cited. Claude passes it two values taken from the document: a `session_id`, which is the last part of the CAISey session link, and a `citation_id`, which appears in the citation. The call asks CAISey nothing and opens no thread. Its result is the cited pages as images.